Amara maintains a staff directory tool for a nonprofit. After her tool changes someone's role in the organization's Anthropic account, she wants to show a confirmation with the person's name and role, and she was about to write a second lookup call to fetch them.

The reply from the Claude API's beta Update User endpoint, `POST /v1/organizations/users/{user_id}`, may cover her need. It returns a `BetaOrganizationUser` object, and the example 200 response has the fields `id`, `added_at` (a timestamp), `email`, `name`, `role` and `type`, with `type` set to `"user"`:

```json
{
  "id": "user_01WxYzAbCdEfGhJkMnPqRsTu",
  "added_at": "2024-10-30T23:58:27.427722Z",
  "email": "user@example.com",
  "name": "Jane Doe",
  "role": "admin",
  "type": "user"
}
```

Amara can read `name`, `email` and `role` from that response for her confirmation message.